**Reviewing what guidance comes bundled**

Before approving a Claude plugin for her department, Ingrid, a director of customer operations, wants an inventory of the working methods it brings, so she can compare them with her own playbook.

Anthropic's Customer Support plugin includes five skills, which hold the frameworks, methods and templates for each area of support work:

- `ticket-triage`
- `customer-research`
- `response-drafting`
- `escalation`
- `knowledge-management`

The skills are listed separately from the plugin's five slash commands (`/triage`, `/research`, `/draft-response`, `/escalate` and `/kb-article`), and they cover the same five areas. Ingrid can review them one at a time. For example, `ticket-triage` contains a P1-P4 priority framework, `response-drafting` contains tone guidelines, and `knowledge-management` contains article structure standards. Each can be set beside the matching chapter of her playbook.